**Where does a home-screen task run its commands?**

Tomás, a financial analyst, types a request on the home screen of Claude Desktop on 3P (third-party): download a public dataset and chart it. Claude's `curl` command fails, while the same command works in his own terminal. He wonders where Claude actually ran it.

His organization has Unified Claude turned on. With Unified Claude on, a task started from the home screen runs its commands in the sandboxed shell, the isolated environment where commands such as `curl`, `pip` and `npm` execute when the agent (the Claude Code engine) runs them in a task.

The shell's proxy rules are therefore the ones that apply. On macOS and Windows, the sandboxed shell follows the operating system's proxy settings, though on Windows only the user's own. On Linux, no proxy settings reach it and its commands connect directly.